Pointing an existing workspace membership at a different person, or at a different Workspace, is not an in-place update in the Anthropic Terraform provider. The old resource is destroyed and a new one is created to replace it. Two arguments of the `anthropic_workspace_member` resource carry this behavior: `user_id`, which is the ID of the User, and `workspace_id`, which is the ID of the Workspace. Changing just one of them is enough to cause the replacement.

```terraform
resource "anthropic_workspace_member" "example_workspace_member" {
  # Changing either of these two replaces the resource
  user_id      = "user_01WxYzAbCdEfGhJkMnPqRsTu"
  workspace_id = anthropic_workspace.example_workspace.id

  workspace_role = "workspace_developer"
}
```